**The reconcile call to Claude's advisor**

A reconcile call is one additional call to Claude's beta advisor tool (`advisor_20260301`), made when data the executor model has retrieved points one way and the advisor model points another. Anthropic's suggested advice-handling block for coding system prompts asks for it in place of silently switching. The same block has the executor give advice serious weight and adapt only if a step fails empirically or primary-source evidence contradicts a specific claim. A passing self-test does not count as evidence that the advice is wrong.